**Controlling web fetch for a whole organization**

*I administer our Claude Console account. Is web fetch purely a per-request choice for developers, or can I disable or limit it centrally? And what would the developers see?*

You have central control. An organization admin can turn off web fetch, the tool that lets Claude retrieve webpages and PDFs, on the Capabilities page of the Claude Console. While it is off, any Messages API request that includes the tool fails with a 400 `invalid_request_error` saying that web fetch is not enabled. If disabling it goes too far, leave web fetch on and use the same Capabilities page to set allowed or blocked domains for the tool.